An office manager at a small accounting practice has asked four colleagues to take the same AI course. She keeps a spreadsheet of who has finished, and she had penciled in her own rule that getting about two thirds of the final answers right counts as done. A colleague asks whether that matches the real requirement.

It does not. The team is taking AI Fluency for Small Businesses on Claude Academy, and that course sets its own bar: a score of 80% or higher passes the final quiz, which has 7 questions. The manager should replace her two-thirds rule with the 80% threshold. She can also ask each colleague for evidence, because a learner who passes gets a completion badge in their account and can share a verifiable link to it.